The Always allow limit in Claude's Microsoft 365 connector keeps Team and Enterprise users from letting 11 email-sending, calendar, automatic-reply, and Teams messaging tools run without asking. It doesn't apply to organizations that added the connector for the first time after November 9, 2026, unless they have enabled HIPAA. Admins in exempt organizations can set each tool to Always allow, Always ask (previously Needs approval), or Blocked, as for any other write tool. Removing the connector and adding it again usually keeps the original install date, so it usually doesn't change whether the limit applies.